**Two tools in my agent, and only one rejects bad arguments on its own. The other crashed on a missing field. Same runner, so why the difference?**

Check which helper defined each tool. In the Claude TypeScript SDK's beta tool runner (`client.beta.messages.toolRunner`), a tool made with `betaZodTool` has every input validated against its Zod schema before `run` is called. That step catches missing or mistyped fields that the SDK's tolerant parser accepted, and `run` never sees input that fails. A `betaTool()` tool described with JSON Schema gets no runtime validation, so its `run` has to inspect the input itself.

Either add those checks or redefine the tool:

```typescript
import { betaZodTool } from "@anthropic-ai/sdk/helpers/beta/zod";
import { z } from "zod";

const getWeather = betaZodTool({
  name: "get_weather",
  description: "Get current weather for a location",
  inputSchema: z.object({ location: z.string() }),
  run: async ({ location }) => `72°F and sunny in ${location}`,
});
```